The Query Routing Playbook in the partner-built Zoom plugin for Claude prescribes an order for chaining skills. Claude starts with `zoom-general` for triage and architecture. It adds `zoom-oauth` if any protected resource access is required. Next it selects one primary runtime/API skill from `zoom-meeting-sdk`, `zoom-video-sdk` or `zoom-rest-api`. After that come the event/media skills, `zoom-webhooks`, `zoom-websockets` and `zoom-rtms`, which are added based on requirements. The plugin is in Anthropic's knowledge-work-plugins GitHub repository.